**Q: If I assign a specific Claude Desktop version through our MDM, it stays on that version until I push a new one, right?**

Not by default. Claude Desktop for Windows checks for updates roughly every four hours and applies them automatically, regardless of the version that your MDM (mobile device management tool) has assigned. The in-app updater and the MDM can therefore conflict with each other.

Decide on one update owner before you deploy. Either the MDM manages versions, with the `disableAutoUpdates` policy set to 1 and new MSIX builds pushed on your schedule, or Claude Desktop manages its own versions, with `disableAutoUpdates` left unset and a custom detection script that accepts any version equal to or newer than the one you provisioned.